A car-repair estimator walks through three stages: diagnose, quote, then book. The developer rebuilds the `tools` array at each stage, and requests to Claude Opus 5.5 sometimes fail with a 400 error, because changing tools can invalidate preserved thinking.

Since the whole toolkit is known up front, declare all of it on the first Claude API request. Set `defer_loading: true` on the tools meant for later stages, keeping at least one tool non-deferred. When booking opens, name that tool in a `tool_addition` block of a system message:

```json
{
  "role": "system",
  "content": [
    {
      "type": "tool_addition",
      "tool": { "type": "tool_reference", "name": "book_slot" }
    }
  ]
}
```

To withdraw a tool, name it in a `tool_removal` block of a system message. The feature is in beta, and either header works: `inline-tools-2026-09-15` or `mid-conversation-tool-changes-2026-07-01`. Leave these messages in place on later requests.